Finding out why a Slack channel in Claude Tag has a particular model, environment, guest policy, reply mode or on/off state means finding where that value came from. The channel object that the beta endpoint `POST /v1/organizations/claude_tag/slack_channels` returns answers this in its `sources` object. Each of `sources.model`, `sources.environment_id`, `sources.guest_policy`, `sources.reply_mode` and `sources.enabled` is either null or a single `BetaClaudeTagSettingSource`, whose `type` names the settings level (for example `slack_channel` or `slack_workspace`) behind the matching value in `settings`.